**Q: If everyone in the MCP Progressive Disclosure WG agrees on a protocol change, does it go straight into the spec?**

Agreement inside the group is only the first step. The Progressive Disclosure Working Group has no authority to approve changes to the Model Context Protocol (MCP) itself, and its recommendations flow through the SEP process. The path depends on the kind of change:

* **Additive spec changes** need WG consensus, followed by Core Maintainer approval.
* **Breaking or fundamental spec changes** need WG consensus, then Core Maintainer approval plus a wider review.

So both kinds pass through the Core Maintainers, and a change that breaks existing behavior or alters fundamentals gets the extra wider review.